Before a member whose role is "Custom" can use a connector tool in Claude Enterprise, Claude looks at what each role grants, merges those grants if the member has several roles, checks the result against the organization-wide tool policy, and finally honors the member's personal approval choice. Those four steps, taken in that sequence, are the layers that determine connector access. Members working in Claude Code, or using write-capable tools in Claude Cowork, pass one more gate.